The founder of a platform startup has a new type of therapeutic but no settled idea of what to aim it at. He wants biology that is already proven, where today's medicines have drawbacks that his approach might avoid.

DrugBank calls these modality-fit targets, and the DrugBank plugin for Claude helps discover them. A modality is the kind of therapy a company works with. A modality-fit target is a validated target where incumbent drugs, the ones already acting on it, carry liabilities that the user's modality could address.

With an active account on DrugBank's Biopharma OS, the founder connects the plugin and asks Claude to look for validated targets whose incumbent drugs carry the liabilities his modality could address. The plugin's target diligence features, which show each drug hitting a target along with adverse effects and interactions, cover related ground.